`"ttl": "1h"` in a Claude API `cache_control` marker keeps a prompt cache entry alive through the pauses of bursty traffic, at the cost of a write billed at 2× base input. On a model whose cache reads cost roughly 0.1×, that write is recovered only from the third request: 2× + 0.2× = 2.2×, against 3× uncached. The default 5-minute lifetime needs two requests, 1.25× + 0.1× = 1.35× against 2× uncached. Read prices differ by model, and cheaper reads move both break-even points proportionally.